The people-report skill, part of the human-resources plugin in Anthropic's knowledge-work-plugins repository, names four situations for its use in its description. They are pulling a headcount snapshot for leadership, analyzing turnover trends by team, preparing diversity representation metrics, and assessing span of control and flight risk across the org. Each situation lines up with one of its report types: headcount, attrition, diversity and org health.